Two Mythos models (`claude-mythos-5-2`, `claude-mythos-5-1`), three Fable models (`claude-fable-5-2`, `claude-fable-5-1`, `claude-fable-5`), two Sonnet models (`claude-sonnet-5-6`, `claude-sonnet-5-5`) and three Opus models (`claude-opus-5-6`, `claude-opus-5-5`, `claude-opus-5`) share one capability. When a safety classifier refuses a request, the API can retry it on a different model. That capability is server-side fallback, offered as a beta on Claude Models on Google Cloud (Anthropic managed) and as a beta on the Claude API.